**Core concepts for Claude's Messages API? Short list, please.**

Start with three:

- **Multi-turn conversations** are exchanges that continue past a single question and answer.
- **System prompts** are instructions that you give Claude apart from the user's messages.
- **Stop reasons** tell you why a response from Claude ended.

These three are among the core patterns of the Messages API, and there are others. The "Using the Messages API" guide on Claude Platform covers them at https://platform.claude.com/docs/en/build-with-claude/working-with-messages. A quickstart request sends just one message with the `user` role, so these patterns are the recommended next topic after that first call works. You will use Messages API patterns in every Claude integration.